**A sharing date that moved forward**

Gabriel manages a research team at a biotech firm and remembers that a colleague shared an analysis Plugin with his group back in spring. The weekly report from IT now shows last Tuesday as the date. He suspects a bug in the report.

The report reads `granted_at` from List Plugin Shares (`GET /v1/organizations/plugins/{plugin_id}/shares`) in the Claude Plugins API, which Claude Enterprise organizations can use. That field records when the share was given, with one exception. A share whose role is later changed in claude.ai is re-granted, and it then carries the time of that change. Gabriel's colleague confirms she changed the group's role on Tuesday.

For such a share, `granted_at` no longer shows the original date. IT relabels the column "granted or role last changed" so that readers interpret it correctly.